Developers building with Claude often want to do some work that involves no language model after one Claude response arrives and before the next request goes out. That in-between processing is optional, and it can be placed between any of the tasks in a sequence. The pattern that makes room for it is the chaining workflow, which divides a large task into ordered subtasks and allows non-LLM processing between them.